Inquiries that arrive at night or over a weekend can be answered, with the CRM updated too, through Claude's Small Business plugin on Pro, Max, Ultra, Team and Enterprise plans. That combined job runs three skills (speed-to-lead, outreach-composer and crm-autopilot) under the /speed-to-lead command. The narrower job of replying quickly, offering real meeting times and flagging hot leads belongs to the individual skill of the same name, speed-to-lead.